**Decision guide: four availability denominator traps in the daily-production-report skill**

Availability, one of the three components of OEE, is run time divided by planned production time. The daily-production-report skill in Anthropic's Claude for Manufacturing plugin tells Claude to take the definition of that denominator from the `## Plant context` block, where the per-site answer captured by the `onboarding` skill is kept, and to state it in the report. Two plants that use different denominators cannot be compared, and neither can one plant before and after it changes its definition. The skill names four situations that distort the figure.

*Did the machine run hours that were never scheduled?* Unscheduled overtime can lift run time past planned production time. Claude is told to report the result as it stands. An availability of 118% is a finding about the schedule definition, and clamping it to 100% would conceal the overtime along with the definitional problem.

*Did a shift begin on one calendar day and finish on the next?* The site's `production_day` attribution rule decides whether the output belongs to the day the shift started or the day it ended, and the report names the convention. A mistake here puts a whole shift of output on the wrong day, so one day looks bad and the next looks good.

*Was the stop a scheduled PM (planned maintenance) window?* That time comes out of the denominator and is not a stoppage. Treating it as unavailability would punish a plant for doing maintenance correctly.

*Was the machine idle because there was nothing to run?* The skill calls this real, common and not a maintenance problem. The plant chooses whether no-demand time is excluded from planned production time, the choice is captured at onboarding, and Claude is told not to decide it while producing the report.